**Does the Access Transparency log depend on us keeping things running, either the verifier or the feature itself?**

The log persists either way. Anthropic maintains your organization's transparency log (beta) whether or not anyone verifies it, so verification is optional and is simply how you check the log yourself. Someone else can check it too: an auditor holding an API key with the Activity Feed scope can verify a sample of events you hand over, using the same steps.

Stopping Access Transparency deletes nothing. The log stays readable and verifiable through the same endpoints. Enabling the feature again continues that same log, and consistency proofs, which show that entries were only appended, span the gap.